This response appeared in the logs of a restaurant chain's admin tool, with HTTP status 409, after it tried to remove the workspace for a discontinued seasonal menu:

```json
{
  "error": {
    "type": "invalid_request_error",
    "message": "The \"claude_proj_01KGp4eZNug9ri4kE35RSppq\" project cannot be deleted as it has chats attached to it. Delete or detach all chats, and try deleting the project again."
  }
}
```

The tool calls Delete project, part of the Compliance API for Claude Enterprise organizations. The menu workspace is a classic project, the kind that bundles chats. A classic project cannot be deleted while even one chat remains attached to it, so resending the request returns the same error.

The chefs' chats must leave first. Each can be deleted with Delete chat, which is permanent, or moved out of the project from claude.ai. After the last one is gone, the tool calls Delete project again with a key holding `delete:compliance_user_data`.